**My gateway strips `Bearer ` from `Authorization` and parses the rest as the agent's JWT. That broke once we switched the entry to `agent_token_header` on self-hosted Claude Managed Agents. What moved?**

The token did. Which header carries the agent identity token depends on the field in the agent's MCP server entry:

| Field in the entry | Agent token | Vault credential |
|---|---|---|
| `auth` | `Authorization: Bearer <token>` | Replaced by the token |
| `agent_token_header` | `Agent-Identity-Token`, no `Bearer` prefix | `Authorization` |

After your switch, `Authorization` holds the vault credential, exactly as it does for an entry with neither field, so your parser is reading the wrong value. Read the token from `Agent-Identity-Token` and use the header's value as it arrives, because there is no prefix to remove.